**Q: I'm new to writing agents for Claude Code plugins. What steps does the sample test-writing agent in plugin-dev follow?**

The sample `test-generator` agent appears in the AI-Assisted Agent Generation Template of the plugin-dev plugin's agent-development skill (anthropics/claude-plugins-official). Its system prompt lists five steps under the heading "Test Generation Process":

```
1. Read target code
2. Identify testable units (functions, classes, methods)
3. Design test cases (inputs, expected outputs, edge cases)
4. Generate tests following project patterns
5. Add assertions and error cases
```

The order puts reading and design ahead of writing. The agent is told to settle which functions, classes and methods can be tested, and to design cases with inputs, expected outputs and edge cases, before it generates tests in the project's patterns. Assertions and error cases are the last step.